**Case study: tracing a usage spike to extra agents in Claude Code**

A developer on a Max plan noticed that a week of refactoring consumed much more of the plan's limits than the number of prompts suggested.

The first stop was `/usage`, run at the Claude Code prompt. On Pro, Max, Ultra, Team, and Enterprise plans, its breakdown suggests a change for each behavior behind 10% or more of recent usage, such as long context or cache misses.

The developer then looked at the attribution breakdown, which shows how much usage came from subagents. That share matters because helper agents add to the total. Each subagent, each agent that a dynamic workflow spawns, and each agent team teammate makes requests of its own, on top of those from the main conversation.

Reviewing the week's work pointed to a further cause. The developer had used an agent team, several Claude Code instances working together, with teammates in plan mode. In that arrangement, teams consume approximately 7x more tokens than standard sessions, because every teammate runs as a separate Claude instance with a context window of its own. The remedy was to give teammates small, self-contained tasks, which limits what each one uses.

One question remained: whether cost reporting itself had changed. Regular Claude Code updates can change how features behave, including cost reporting, so the developer ran `claude --version` to note the current version. A separate question about an account charge went to Anthropic support, which handles billing questions.